Migrating a Claude reporting job from the legacy Admin API reports to the beta Usage and Cost Analytics API means rethinking page size. In `usage_report/messages` and `cost_report`, a page is measured in buckets: 7 by default and up to 31 for `1d`, 24 and up to 168 for `1h`, 60 and up to 1,440 for `1m`. The new endpoints measure a page in rows, defaulting to 20 with a ceiling of 1,000. The parameter is called `limit` in both, so a value copied across counts something else.